**tau2-bench's `requires-python` line under `uv`**

The setting `requires-python = ">=3.12,<3.14"` in tau2-bench's `pyproject.toml` makes uv resolve for Python 3.13 as well as 3.12. Some transitive dependencies, such as `aws-sdk-bedrock-runtime`, have no 3.13 wheel, so uv's 3.13 resolution split fails even when the active interpreter is 3.12. The τ-bench setup guide of Anthropic's "Picking the Right Model" workshop fixes this by narrowing the line in the local clone:

```toml
requires-python = ">=3.12,<3.13"
```

It warns against just passing `--python 3.12`, because uv's universal lock still resolves for 3.13.